The Privacy Counsel Plugin, named `privacy-legal`, is part of Anthropic's GitHub repository anthropics/claude-for-legal. It supports four in-house privacy counsel workflows: reviewing data processing agreements (DPAs), drafting responses to data subject access requests (DSARs), generating privacy impact assessments (PIAs), and analyzing gaps between a regulation and existing policy. The plugin is built around a team practice profile, which it learns from the team's actual privacy policy, its DPA template and a reference PIA.